The scientist who must approve a shortlist at design review missed the run itself and wants one document explaining how several hundred candidates became about thirty. In Anthropic's Binder Gauntlet workflow, that document is `report.md`, which Claude writes to the working folder.

It gives the chosen binding site and the reasoning for it, along with the tools and settings used. It counts the candidates generated, screened and kept at each stage. It records where the binder-gauntlet skill's checks changed a decision and how the final panel was selected. It presents the numbers and states what they measure. It also includes a list of items to verify by hand, which the design brief frames as what a protein scientist should verify before ordering anything.